The Geekbot integration for Claude devotes seven of its 17 listed tools to standups and reports. Three carry standup in their names: `create_standup`, `list_standups` and `get_standup_participation`. The other four concern reports: `post_report`, `list_reports`, `edit_report` and `delete_report`. Geekbot is an assistant for Slack and Microsoft Teams, and connecting it to Claude requires a Geekbot paid plan.